Each of Henrike's consulting clients has settled on a different cloud vendor. One retailer runs on Amazon's cloud, a publisher on Google's, and a manufacturer on Microsoft's. She would like to recommend a single AI model that all three can reach through the vendor they already use.

Claude Fable 5.1 fits. Anthropic's changelog says the model is on four platforms: the Claude API, Amazon Bedrock, Google Cloud, and Microsoft Foundry. The retailer can use Amazon Bedrock, the publisher Google Cloud, and the manufacturer Microsoft Foundry. A client who prefers Anthropic's own interface can use the Claude API.

That list of four is given for Fable 5.1, the successor to Claude Fable 5 for long-running agentic coding, knowledge work, and research. Claude Mythos 5.1, which shipped alongside it, is for Project Glasswing participants.